**Where does the permission setting go for a tool I defined myself?**

For the built-in toolset I used `default_config`. Is a custom tool in Claude Managed Agents configured the same way?

**Answer:** Not quite. In Claude Managed Agents (beta), a custom tool takes `permission_policy` directly in its definition, next to `name`, `description`, and `input_schema`. This Python SDK example chooses `auto`, where the server decides to allow, deny, or ask:

```python
agent = client.beta.agents.create(
    name="Support Agent",
    model="claude-opus-5-6",
    tools=[
        {
            "type": "custom",
            "name": "add_ticket_note",
            "description": "Add an internal note to one support ticket and return the note ID.",
            "input_schema": {
                "type": "object",
                "properties": {
                    "ticket_id": {"type": "string", "description": "The ticket ID"},
                    "note": {"type": "string", "description": "The text of the note"},
                },
                "required": ["ticket_id", "note"],
            },
            "permission_policy": {"type": "auto"},
        },
    ],
)
```

Beforehand, confirm that your application acts on each call's outcome.